**Can I define outcomes for Managed Agents on Amazon Bedrock?**

*I saw `user.define_outcome` among the event types for Bedrock sessions, so I assumed outcomes work there. Can I send one to tell the agent what to produce?*

No. The type does appear among those named by the beta List Events endpoint, but Amazon Bedrock does not support Managed Agents outcomes. Any request that sends a `user.define_outcome` event, the event whose `description` states what the agent should produce, fails with a 400 error.

To recognize this failure in code, inspect `error.details.error_code`. When the error includes details, that field has the value `feature_unsupported_on_platform`. Since details are not guaranteed to be there, check that `error.details` exists before reading the code.